Remote Control is the prerequisite for cross-session messaging beyond one machine in Claude Code. Claude finds your cloud sessions and your sessions on other machines only from a session that is connected to Remote Control. That connection needs a claude.ai sign-in as the session's active authentication, along with the other Remote Control requirements. Claude can't find those sessions when you authenticate with an API key, or on Amazon Bedrock, Claude Platform on AWS, Google Cloud's Agent Platform or Microsoft Foundry.